Suggesting prompts between turns requires acting at three moments: when a turn ends, when the area above the prompt is drawn, and when the next turn begins. Those moments correspond to the hooks `turn.complete`, `ui.render` and `turn.start`. A plugin in anthropics/claude-plugins-community uses these three to request suggestions, display them and hide them again. That plugin is next-steps, a function-hooks plugin, and the file to open for its hook code is `hooks/register.tsx`.